A freelance translator on a Max plan is following a friend's directions for setting up a repeating job in Claude. The friend says to switch the message box from "Chat" to "Cowork," but neither option appears on the translator's screen.

Their absence means he has the new Claude experience, which combines chat and Cowork into one. The message box is the test: once it no longer shows "Chat" and "Cowork" options, the new experience is active, and some steps may look different. It is rolling out to Pro, Max, and Ultra plans. On Team and Enterprise plans, it is available where **Chat and Cowork unified** is turned on.

In the new experience, he can create a scheduled task from any conversation by describing the job and how often it should run.